Where should an access token from the `ant` command-line tool not be placed? One Claude API header is limited to API keys, and a token obtained through `ant auth login` is not an API key. The token travels as a bearer token in `Authorization`. The header to keep it out of, because it is only for API keys, is `x-api-key`.